Kenji runs communications for a museum and has found a video clip he likes for an exhibition trailer. Before downloading it, he wants to know whether he is allowed to use it that way.

The Getty Images MCP server addresses this under the heading "Review licensing before you commit." Its listing in the Claude marketplace says it shows usage rights and restrictions for any image or video directly in the conversation, so users know what is cleared to use before they download. Kenji can ask Claude about the clip, read the rights and restrictions in the chat, and compare them with his plan for the trailer. If the terms don't fit, he can look for another clip without having downloaded the first. Access requires an existing Getty Images Premium Access subscription or Editorial Subscription permission.